**Is the tool schema just "all public members, nothing else"?**

*I assumed Java visibility alone decides which parameters Claude sees for a class-based tool, so I was about to reshuffle my modifiers.*

You can leave the modifiers alone. The Anthropic Java SDK gives you one annotation for each direction when it generates the JSON schema for a tool's parameters. `@JsonIgnore` takes a `public` field or getter method out of the schema. `@JsonProperty` brings a non-`public` field or getter method into it.

```java
@JsonClassDescription("Search the product catalog")
static class SearchCatalog {

    @JsonProperty
    private String query;   // included despite being private

    @JsonIgnore
    public int callCount;   // excluded despite being public
}
```

When you pass `SearchCatalog.class` to `addTool()` on the beta `MessageCreateParams` builder, the schema contains `query` and leaves out `callCount`.